To save effort, the team behind a grant-writing helper for nonprofits would like one shared client object for all Claude traffic. They already use Anthropic's SDK client for the Claude API, it labels each request with the nonprofit it serves, and they hope to aim it at Amazon Bedrock too.

That client is the wrong one for Bedrock. The label is a user profile ID, the value that attributes a request to an end customer, and the Claude API client writes it into the `anthropic-user-profile-id` header. Amazon Bedrock doesn't read that header, so the requests would go unattributed, possibly with no error to show it.

The latest SDK client for Claude in Amazon Bedrock (`bedrock-mantle`), named `AnthropicBedrockMantle` in Python, is the one to use. It puts the ID in a top-level `user_profile_id` field of the request body.